# The Default option and the model allowlist in Claude Code

Administrators limit the models that Claude Code users can choose with `availableModels`, an allowlist delivered through managed settings. The `/model` picker also offers a Default option, which resolves to the runtime default model for the account. With prefix matching, the default way entries are matched, the allowlist alone can leave Default pointing at that runtime default. An administrator who wants to restrict that particular model must therefore either add `enforceAvailableModels` or block the model directly.

Enforcement takes two keys in managed settings, and the list must contain at least one entry:

```json
{
  "availableModels": ["sonnet", "haiku"],
  "enforceAvailableModels": true
}
```

Both keys belong together in the highest-ranked managed source that the organization delivers. Sessions that go through the Claude apps gateway use a separate procedure for starting on a model the policy allows.

Once enforcement is on, a member whose account-type default falls outside the list is moved to the first listed model that the member can use. One exception applies: an excluded default of Opus 5.6 or Sonnet 5.6 moves to version 5.5 instead, provided the list permits that version.

Two configurations undermine enforcement. The first is a list in which some member can use none of the models. Under default prefix matching, such a member can choose Default and run a model outside the list, so at least one entry should be usable by every member. The second is the empty list. With `availableModels: []`, Claude Code blocks every named model selection, but `enforceAvailableModels` has no effect.